**Q: Checking my mental model: `./CLAUDE.md` is for the whole team and `./.claude.local.md` is just for me. Right? Are there other locations?**

That's right, according to the claude-md-improver skill in the CLAUDE.md Management plugin (anthropics/claude-plugins-official). It lists five types of CLAUDE.md file, the files that give Claude Code its context:

- **Project root**, `./CLAUDE.md`: primary project context, checked into git and shared with the team.
- **Local overrides**, `./.claude.local.md`: personal or local settings, gitignored and not shared.
- **Global defaults**, `~/.claude/CLAUDE.md`: user-wide defaults across all projects.
- **Package-specific**, `./packages/*/CLAUDE.md`: module-level context in monorepos.
- **Subdirectory**, in any nested location: context specific to a feature or domain.

A preference meant for every project you work on fits the global defaults file.